A travel-booking assistant built on Claude Sonnet 5.5 mostly gets fast replies, but now and then a customer leaves to check dates with family. Its developer already pays for the 1-hour duration of prompt caching (the Claude API feature that stores a repeated prompt prefix) and wants to trim the cost further.

Keep-alive requests are an option. These are minimal requests, sent during a pause, that refresh a 5-minute cache entry so it survives until the customer returns. Anthropic sent them with `max_tokens: 1` in its cost measurement.

On a 20-issue triage job on Claude Sonnet 5.5, with pauses lasting 6 to 32 minutes, keep-alive requests averaged 16% less than the 1-hour setting when 5% of turns were paused and 8% less when 10% were. Those savings apply to occasional pauses. With a pause of 6 minutes or more before every turn, keep-alive cost more.